Microsoft Foundry users who hadn't chosen a model in Claude Code went from Sonnet 5.5 to Sonnet 5.6 with v2.1.354, as did other setups whose default had been Sonnet 5.5. Accounts with an Opus default went to Opus 5.6 in the same release, provided the account could use Opus 5.6 and `opus` resolved to that model on their provider. Both shifts were changes to what the `default` model alias resolved to.